Security, Data and Performance are the last three categories in the taxonomy of the ticket-triage skill, which belongs to Anthropic's customer-support plugin. Security covers security concerns, data access or compliance questions; its signal words include data breach, unauthorized, GDPR, SOC 2 and vulnerability. Data covers data quality, migration and import/export issues, such as missing data, incorrect data or duplicates. Performance covers speed, reliability or availability issues, signaled by slow, timeout, latency, down or degraded.